A finance manager on the Claude Team plan has a month-end reporting workflow in Claude and wants it available to the whole company instead of walking people through it one at a time. A colleague told her to look for a "Publish to org" button, but she can't find one. The workflow is a skill, and publishing makes a skill available to the organization when an owner has turned publishing on. Two causes can hide the button. The organization's Publishing setting may be off, or the skill may be one that she didn't create herself. She should first confirm authorship: did she make this skill, or did it come from someone else? If she did create it and "Publish to org" is still absent, her organization owner is the person to ask.